**Identical retries and token counting after a history edit**

A retry loop that resends an unchanged body will keep failing once a Claude API request holds a thinking block whose preceding context (system prompt, tools or earlier messages) was edited and the API has rejected it. No number of identical attempts gets through. A call to `count_tokens` on that conversation can fail in the same way. On models such as Claude Opus 5.6 and Claude Mythos 5.2, this failure is the history-editing check's 400, whose message says ``Invalid `signature` in `thinking` block. The block is bound to a different conversation.``